**Can I let a dashboard check on a message batch on Claude Platform on AWS while keeping it from fetching the outputs?**

Not through `GetBatchInference`, because that one IAM action covers both routes:

```text
GET /v1/messages/batches/{id}
GET /v1/messages/batches/{id}/results
```

The first returns batch metadata and the second downloads the results, so a dashboard role allowed this action can do both.

Check the managed policies attached to the role as well. `AnthropicReadOnlyAccess`, `AnthropicInferenceAccess` and `AnthropicLimitedAccess` each contain a `Get*` wildcard that matches `GetBatchInference`, which means any of the three grants access to batch results.